**We're a small shop with just a Claude Console account. I'd like the Compliance API key that covers nearly everything. Can we get it?**

The key you mean is the Compliance Access Key, and only organizations that are part of a Claude Enterprise tenant can provision it. It works with all Compliance API endpoints except parts of the Safety Cases API. Its reach includes the Activity Feed, chats, files, projects, sessions in apps such as Cowork and Claude Code, users, organization metadata and organization settings.

A standalone Claude Console organization on the Claude API takes a different route: after enabling the Compliance API, it creates a new Admin API key, which reaches the Activity Feed.